An exit status is enough to tell whether the Claude API is enforcing preserved thinking, the match between a `thinking` block and its preceding conversation on Claude Fable 5.1 and similar models. A non-zero exit from a three-request test signals that the check is not running. Python 3 alone runs the test, with no dependencies, and the same holds for `prefix_diff.py`. Of the two scripts, just the probe's live modes require credentials, which are never printed by either one. The test is invoked as `drop_block_probe.py --self-test`.